When Claude asks where the pointer is, a stamp dealer's automation captures the cataloging program's window, paints a red circle on the spot and returns the picture. It also writes a paragraph describing every click.

Both efforts exceed what the computer use tool (`computer_toolset_20260801`) on the Claude API calls for. With a model such as `claude-opus-5-6`, the content of a `tool_result` follows the member tool that was called:

- `screenshot` and `zoom`: an image.
- `cursor_position`: the coordinates, written as text.
- Other members, for instance `left_click` and `type`: a short text acknowledgment.

A finished click can be reported like this:

```json
{
  "type": "tool_result",
  "tool_use_id": "toolu_01WkoTUvSHDzTBu2xnGk8Ep8",
  "toolset_name": "computer",
  "content": [{"type": "text", "text": "OK"}]
}
```

The red circle gives way to a line of text, and images are needed only when Claude looks at the screen or magnifies part of it.